**Q: Which client class for Claude on Vertex AI? Python.**

Use `AnthropicVertex`. It is the client in the Anthropic Python SDK that is designed specifically for Google Cloud's Vertex AI. You import it from the `anthropic` package and create it with two arguments, a region and a project ID:

```python
from anthropic import AnthropicVertex

client = AnthropicVertex(region="global", project_id="your-project-id")
```

Replace `"your-project-id"` with your own Google Cloud project ID. The SDK has to be installed with the `[vertex]` extra, which supplies the components for connecting to Vertex AI. Once the client exists, you send requests to Claude with `client.messages.create`.